A client's investment preferences and tax-budget preferences are the basis on which an advisor can generate a personalized Tax Transition Proposal and compare different realized capital-gain scenarios for a move to a new strategy. The J.P. Morgan Asset Management (55ip) listing in the Claude marketplace, which describes a connector reserved for existing 55ip clients, credits this ability to 55ip's ActiveTax Technology®.